**Q: Embeddings are embeddings, surely? I run a search tool for beekeeping forums and doubt the model's background changes anything.**

The background does matter. An embedding model trained on a larger dataset, or on data more specific to your domain, generally produces better embeddings for text in that domain. For beekeeping posts, it is worth checking how relevant each candidate model's training data is to that subject. This is a general tendency and carries no guarantee.

Customization is a second route. Some vocabulary is unique to a field or community, and performance on it can improve through continued training on private data or by specializing a model for a very specific domain. Ask each provider which options it has. For a Claude Platform project the provider will be a third party, since Anthropic doesn't offer an embedding model.